A junior developer, Olu, clicks a step in his team's runbook and a terminal opens with several lines of text already typed into Claude Code. He did not write them, and a notice under the input box makes him wonder whether something went wrong.

Nothing is broken. The runbook step was a Claude Code deep link, a `claude-cli://` URL that opens a session with a pre-filled prompt. When a session starts this way, a warning line below the input box reads `Prompt from an external link`. It stays visible until the user sends the prompt or clears it. The text has not been sent yet, so Olu can read it, change it, and press Enter to send it, or clear the input box if he does not want it.